How many login settings does the config need? That question stops a sysadmin at a regional bus operator, who is wiring a route-disruption agent's server to the HashiCorp installation that the company runs in-house.

The answer on self-hosted Claude Managed Agents is exactly one. A `secret_store` block for HashiCorp Vault takes `type: hashicorp_vault`, the Vault `address`, a `prefix` reserved for the server's secrets, and one of three login methods: `approle`, `kubernetes`, or `token_file`.

```yaml
secret_store:
  type: hashicorp_vault
  address: https://vault.internal:8200
  prefix: cma-server/prod/
  approle:
    role_id: <role-id>
    secret_id_file: /run/vault/secret-id
  #kubernetes: { role: cma-server }
  #token_file: /run/vault/token
```

Here `approle` is active and the other two stay commented out. The server writes new vault credentials' secrets under the prefix. If `address` is later pointed at another Vault, it stops finding older secrets until the old value is restored.